**Worked example: mapping a Zoom IQ app's calls to classic OAuth scopes**

Suppose an app uploads files to Zoom IQ, displays conversations and shows deals. The classic scope reference in the Zoom plugin for Claude, `classic-scopes.md`, pairs each OAuth scope (a named permission) with its associated APIs, so each feature can be traced to a scope.

*Uploading.* Zoom IQ has three file upload APIs: Upload IQ file, Upload iq multipart file, and Initiate and complete a multipart upload. All three are associated with `iq_conversation:write` and with `iq_conversation:write:admin`.

*Displaying conversations.* The app calls List conversations and Get conversation information. Both write scopes already cover these reads, together with Get conversation interactions, Get conversation content analysis and List scheduled meetings. The scope chosen for uploads therefore covers this feature too.

*Showing deals.* The deal screen calls List deals, Get deal information and Get deal activities. These three APIs, plus their deprecated versions, are what `iq_deal:read` and `iq_deal:read:admin` cover. Both are described as "Retrieve ZoomIQ Deal information with activity".

With the non-admin variants, the result so far is:

```
iq_conversation:write
iq_deal:read
```

*A later change.* The app gains a button that removes an activity from a deal. Delete activity from the deal appears under `iq_deal:write` and `iq_deal:write:admin` ("View and manage deal activities"), and it is the only write API listed for them. Those scopes also cover the three deal reads and the deprecated version of each of the four APIs, so the list becomes:

```
iq_conversation:write
iq_deal:write
```